Asking first is required of a platform on Claude Platform when the customer it is taking off Enterprise Frontier Safeguards (EFS) holds their own bucket. After the move, that customer's requests no longer involve their bucket or their key. They are handled under a different set of storage, retention and Anthropic Human Review settings, namely those that belong to the workspace without EFS, through which the platform now sends the requests.